Farida's catalog of Claude plugins sits on the same origin as her company's inference gateway, on a domain the company runs itself. She marked two plugins in `marketplace.json` for automatic installation. After laptops updated to Claude Desktop 19.9903.0 on 3P, employees found all twelve plugins installed.

The cause is her configuration entry: a `url` marketplace set to `"auto_install"` with no pin, meaning no `manifestSha256`. Before 19.9903.0, such an entry on an organization's own server behaved as `"available"`. Once a device updates, an unpinned `"auto_install"` or `"required"` `url` entry on the inference gateway's or bootstrap server's origin installs every plugin in the marketplace, not only those that `marketplace.json` marks, if that origin isn't on a public host.

Farida should set the entry's `installationPreference` to `"available"` before the remaining devices update, which keeps the unmarked plugins optional.